Each time a test prompt failed to activate her event-planning Agent Skill, Fatima copied a word from it into the `description`: "offsite," then "retreat," then "kickoff." After several rounds the scores had flattened and the text read like a word list.

Adding specific keywords from failed queries is overfitting: it fixes those phrasings without helping new ones. The better move is to find the general category or concept the failed queries share, in her case organizing company gatherings, and address that in the description.

Her plateau calls for a second change. When several iterations leave an author stuck, a structurally different description is worth trying in place of more incremental tweaks. A new framing or sentence structure may break through where further refinement of the same text cannot.